`CleanupAllShares()` is a public method of the Zoom plugin's `ScreenShareManager` example for the Zoom Video SDK on Windows, called from `onSessionLeave()`. It walks the tracked subscriptions, calls `unSubscribeWithView` on the canvas of each one that is subscribed, and then empties the list.

```cpp
void CleanupAllShares() {
    for (auto& sub : activeSubscriptions_) {
        if (sub.isSubscribed && sub.action) {
            IZoomVideoSDKCanvas* canvas = sub.action->getShareCanvas();
            if (canvas) {
                canvas->unSubscribeWithView(mainShareWindow_);
            }
        }
    }
    activeSubscriptions_.clear();
}
```